**What is Jaz Accounting, and who is it meant for?**

Jaz Accounting is a plugin listed in the Claude marketplace, at claude.com/marketplace/plugins/jaz-accounting. Its listing carries the tagline "Fastest way to manage money" and says it is built for accountants, finance teams and the businesses they serve. The intended audience therefore has two sides: the people who do accounting and finance work, and the businesses on whose behalf they do it. The listing has an "Add to Claude" link, and the tools it names cover areas such as accounts, contacts, invoices and bills.